Early in June, a piano teacher with a small studio asks Claude to reconcile her accounts but doesn't say which period she means. She could be thinking of May, or of an April she never finished.

Step 1 of the month-end-prep skill in Anthropic's small-business plugin settles this before anything else happens. The skill, which reconciles an accounting ledger against payment processor settlements, tells Claude to ask the user which month to close. If the user doesn't specify, the default is the prior calendar month, which for the teacher is May. Claude is also told to confirm the month before pulling any data, so she can say April at that point if April is what she meant. The later steps fetch the ledger's reports and the processors' settlements for the agreed month.